**`sessionStore` option (alpha, Claude Agent SDK for TypeScript)**

`sessionStore` was added as an alpha option in version 0.2.113 of the Claude Agent SDK for TypeScript, on both `query()` and the session helpers. It mirrors session transcripts to external storage. Several related pieces shipped with it: the types `SessionStore`, `SessionKey` and `SessionStoreEntry`, a reference implementation named `InMemorySessionStore`, and the function `importSessionToStore()`, which migrates existing sessions.